Giving Claude 17 desktop-control tools on the Claude API takes only one item in `tools`. Actions like `zoom`, `type`, `left_click`, and `screenshot` arrive together because Anthropic defines them as members of one client toolset, whose calls your application executes. That toolset is the computer use tool, declared here with the Python SDK:

```python
client = anthropic.Anthropic()

response = client.messages.create(
    model="claude-opus-5-6",
    max_tokens=1024,
    tools=[{"type": "computer_toolset_20260801"}],
    messages=[{"role": "user", "content": "Save a picture of a cat to my desktop."}],
)
```